Every object has to be closed to undeclared keys before a schema can be used with Claude structured outputs, the API capability that holds responses and tool inputs to a JSON schema. When reviewing a schema, find each `"type": "object"`, at the top level and deeper down, and confirm that it has `"additionalProperties": false`. A value of `true`, or a subschema as the value, is not supported, since `false` is the only value the Claude API supports for this keyword.